"Tool use overview" is the first lesson of Anthropic's tool use course in the anthropics/courses GitHub repository, and it is where Anthropic recommends that learners begin. The reason Anthropic gives is that each lesson builds on key concepts taught in previous ones. Five more lessons follow the overview in this six-lesson course on implementing tool use with Claude.